**`disableAllHooks`, `allowManagedHooksOnly` and supplied hooks**

`disableAllHooks`, when set in the managed settings that Claude Code applies, stops the hooks that Anthropic's control plane supplies to a self-hosted session from running. `allowManagedHooksOnly` is a related setting that keeps certain categories of hooks loaded, and the supplied hooks aren't among them. Managed settings thus still govern these hooks, which runners install on Claude Code v2.1.229 or later. Self-hosted environments are in public beta on Team and Enterprise plans.